**Q: If our server sends Claude Desktop a config with one bad value, does the whole thing get thrown out?**

Not for the two cases that Claude Desktop v1.32352.0 (2026-08-17) addressed in third-party (3P) deployments.

- **Invalid connection value:** the app reported that field by name and kept the organization's other settings in force.
- **Non-Anthropic model entry:** the app skipped the entry with a warning instead of invalidating the whole configuration.

To troubleshoot a served configuration on that version or later, look for the named field or the warning about the skipped model, and correct that one item.